**Progress summaries without a display setting on Claude Sonnet 5.5**

One Claude Sonnet 5.5 configuration returns summaries of the model's between-tool notes with no display option set. The progress-update `thinking` blocks arrive already holding summary text, and an application shows users whichever blocks are not empty. That configuration is the no-up-front-thinking mode, available at `high` effort or below:

```json
"thinking": {"type": "between_tools"}
```

An integration moving over from adaptive thinking should drop its `display` field (`display_` in Ruby, `Display` in C# and Go). Under `between_tools`, `type` is the only permitted field in `thinking`, and a request with any other fails with a 400 error.